A workflow run's thread is the one kind of thread that idleness alone does not make archivable in a Claude Managed Agents (beta) multiagent session. A thread is a context-isolated event stream in which one agent runs, and a run is what an agent starts when dynamic workflows are enabled and a task has many pieces. As long as the run is open, its threads cannot be archived. All other threads in the session follow the ordinary rule and can be archived once they are idle.